`.model("some-new-model")` on `MessageCreateParams.builder()` is a `String` overload in the Anthropic Java SDK, and it means the same as `.model(Model.of("some-new-model"))`. The overload calls `of(...)`, the factory method that turns any string into an instance of an enum-like class such as `Model`. Builder methods that take enum-like types often have such an overload, though not necessarily all of them do.

```java
import com.anthropic.models.messages.MessageCreateParams;

MessageCreateParams params = MessageCreateParams.builder()
    .model("some-new-model") // same as .model(Model.of("some-new-model"))
    .maxTokens(1024L)
    .addUserMessage("Hello, Claude")
    .build();
```